**Organization settings > Cowork: configuring OpenTelemetry export**

Organization settings > Cowork is where an admin on a Team or Enterprise plan sets up export of Claude Cowork events to an OpenTelemetry collector. The steps there are:

1. Enter the **OTLP endpoint**, which is the collector's URL.
2. Select the **OTLP protocol** the collector uses, either HTTP/JSON or HTTP/protobuf.
3. Add any **OTLP headers** required for authentication, such as a bearer token.
4. Save the settings.

Events start flowing to the collector immediately. Anthropic's servers keep the authentication headers encrypted at rest.